**What an agent version entry contains on Amazon Bedrock**

Someone parsing the versions of a Managed Agents (beta) agent on Amazon Bedrock finds the version number in `version` and the agent ID in `id`. An entry also shows `name`, `model`, `type`, `created_at`, `updated_at`, `archived_at` and `resource_arn`:

```json
{
  "id": "agent_011CZkYpogX7uDKUyvBTophP",
  "archived_at": null,
  "created_at": "2026-03-15T10:00:00Z",
  "model": {
    "id": "us.anthropic.claude-sonnet-5-5"
  },
  "name": "My First Agent",
  "resource_arn": null,
  "type": "agent",
  "updated_at": "2026-03-15T10:00:00Z",
  "version": 1
}
```

This object is the `data` item from the example 200 response of the Claude API's List Agent Versions endpoint, `GET /anthropic/v1/agents/{agent_id}/versions`.